**Changing one group or many**

When several groups in a Claude Enterprise organization need their settings changed together, the admin ticks their checkboxes in the groups list, which brings up the "Edit settings" button. For a single group, such as adding or removing members, updating custom role assignments, adjusting visibility settings, or changing the group name or display name, a click on the group opens its edit form. Renaming and membership changes there don't apply to SCIM-synced groups: Claude doesn't allow renaming them, and the identity provider manages who belongs.